**Choosing the number that tracks history rewrites**

A single total of lost thinking blocks mixes two causes on Claude models with preserved thinking, which include Claude Fable 5.2 and Claude Mythos 5.2. Some blocks are lost because the harness, the code that assembles each request, changed something it had already sent. Others are lost because the conversation moved to a model that cannot read them. A Claude API response labels the second group `model_binding_mismatch`, from the model check, and those get their own tally. The figure that reflects the harness's edits comes from the prefix check: the count of `prefix_binding_mismatch` entries.